`client.organization.invites.create()` invites a user to an organization through the Claude Admin API in the Python SDK. It takes an `email` and a `role`, and the invite it returns has `id`, `email`, `status`, and `expires_at`. In a Claude Console organization, inviting a member is a sensitive action that by default accepts only an `org:admin` access token, so set `ANTHROPIC_AUTH_TOKEN` and unset `ANTHROPIC_API_KEY`.

```python
client = anthropic.Anthropic()

invite = client.organization.invites.create(email="user@example.com", role="developer")

print(f"id: {invite.id}")
print(f"email: {invite.email}")
print(f"status: {invite.status}")
print(f"expires_at: {invite.expires_at}")
```